An accountant at a consulting firm needs to divide Claude costs among practice groups. He has been copying figures off the screen into a spreadsheet, one person at a time, and the totals keep drifting.

The Claude Enterprise spend report gives him the data as a file. It is a CSV of spend data exported from the analytics dashboard for a period of the admin's choosing, reaching up to 90 days back. Each row represents one member's use of one model and shows the product, requests, tokens, and spend. A consultant who used two models therefore takes up more than one row, so the accountant should sum the rows for each member before allocating costs. Because an export goes back no further than 90 days, a request for older data falls outside what the report covers.